Samira took over an infrastructure team last month and keeps a handwritten log of who touched which access rule. The log has a gap for the rule that admits the deploy pipeline to Anthropic, and she wants dates and people for it.

The rule is a federation rule, which binds an external OIDC identity to Anthropic. Fetching it from the Claude API's beta endpoint `GET /v1/organizations/federation_rules/{federation_rule_id}` can fill the gap, since the example response pairs three timestamps with three actor fields:

```json
{
  "created_at": "2024-10-30T23:58:27.427722Z",
  "created_by_actor_id": "created_by_actor_id",
  "updated_at": "2024-10-30T23:58:27.427722Z",
  "updated_by_actor_id": "updated_by_actor_id",
  "archived_at": "2019-12-27T18:11:19.117Z",
  "archived_by_actor_id": "archived_by_actor_id"
}
```

This excerpt uses placeholder values and covers creation, update and archiving. For the call, Samira needs an OAuth access token with the `org:admin` scope, which `ant auth login --scope org:admin` provides; Admin API keys are not accepted.